**When I run the customize command in Legal Builder Hub, what will I see first? I don't really remember what's in my profile.**

You don't need to remember. After reading your config, the `customize` skill in Anthropic's Legal Builder Hub plugin directs Claude to lay out a grouped map of the profile, with a one-line summary of the current value in each group. There are eight sections:

- Company / who you are
- Your practice profile
- Installed starter pack
- Watched registries
- Update preferences
- QA strictness
- Skill install defaults
- Integrations

With that overview in front of you, the skill has Claude ask what you would like to adjust. You can pick one of the sections or describe the change in your own words.